A QA engineer, Dmitri, has to write a smoke test for a server that shows a clickable dice view in Claude chats. He can fetch the view from the command line, but he needs to know which fields a correct reply contains.

The view is an MCP App, interactive UI that an MCP server renders inside a Claude conversation, and a host loads it with `resources/read`. The reply holds a `contents` entry with three values to assert on: the `ui://` URI in `uri`, the MCP App MIME type `text/html;profile=mcp-app` in `mimeType`, and the UI's HTML in `text`. For the quickstart server it begins like this:

```text
data: {"result":{"contents":[{"uri":"ui://quickstart/dice","mimeType":"text/html;profile=mcp-app","text":"<!DOCTYPE html>\n<html><head><meta charset=\"utf-8\"> ...
```

In the JavaScript server code, `mimeType` is set to the `RESOURCE_MIME_TYPE` constant imported from `@modelcontextprotocol/ext-apps/server`.